A prompt asking Claude to download an extra Python package and use it in its sandbox won't get that package, since the sandbox is cut off from the internet and offers only its pre-installed libraries. Python itself needs no setup: it is already there. Claude saves its program using the file operations sub-tool and afterwards executes it through a Bash command. These are properties of the container behind the code execution tool in the Claude API.